The expression `claims.google.compute_engine.project_id == "my-project"` is an example `condition` for an Anthropic federation rule, the resource in Workload Identity Federation (WIF) that decides which Google-signed identity tokens can be exchanged for a short-lived Claude API access token. On Google Kubernetes Engine (GKE), it restricts the rule to the nodes of a single Google Cloud project, here `my-project`. The check is intended for identity tokens that the workload requested from the metadata server with `format=full`.

```text
claims.google.compute_engine.project_id == "my-project"
```